Caching deserves no credit for a cheaper total in Anthropic's August 2026 triage-agent test on Claude Sonnet 5, where sessions that changed effort and tools right after their first summary undercut sessions that changed nothing. Two other causes were at work: the cheaper sessions began at low effort, and two unchanged sessions were summarized a second time late on. The summaries came from compaction with an 80,000-token trigger, which first fired between requests 21 and 25, at request 22 in 16 of 21 sessions.